Markets, products and vendors are the subjects of a group of 12 tools available to Claude for IDC research. Four are list tools: `techleader_list_market_categories`, `techleader_list_markets`, `techleader_list_products` and `techleader_list_vendors`. Four get tools have `market` in the name: `techleader_get_market`, `techleader_get_market_requirements`, `techleader_get_market_vendor_details` and `techleader_get_market_vendor_ratings`. The other four are `techleader_get_product`, `techleader_get_vendor`, `techleader_get_vendor_info` and `techleader_get_vst_data`. They are the `techleader` tools of the IDC Quanta connector, listed in the Claude marketplace.